# Worked example: reporting on a Claude Code Review pilot

An engineering manager has turned on Code Review, the Claude Code feature that reviews pull requests (PRs), for a few representative repositories, with the **Review runs** setting at **Once after PR creation**. Several reviews have run, and she wants to report projected cost and developer response.

**Gathering per-repository numbers.** At claude.ai/analytics/code-review she selects the month when most pilot reviews ran and opens **Repository breakdown**. Each repository has its own counts of PRs reviewed, comments resolved, and review runs, plus an estimated cost. A per-PR view is there when she wants to look at individual pull requests.

**Projecting spend.** She reads each repository's **Avg $/run** value and multiplies it by the number of pull requests that repository opens in a month. For a repository that will use **After every push**, she multiplies again by the typical number of pushes per pull request.

**Labeling the estimate.** Her report states that Repository breakdown prices reviews at list price, before any discounts or credits, and that it includes only reviews Claude posted on a pull request. Her projection inherits both limits.

**Showing developer response.** She quotes **Code Review feedback**, the count of review comments that auto-resolved when a developer addressed the issue.

**Answering finance.** A finance colleague asks what the pilot actually cost. She doesn't send the dashboard figures, since analytics costs may not equal the invoiced amount. She points him to the organization's Anthropic bill, which holds the invoice-accurate Code Review spend.